**Anthropic Java SDK 3.16.0**

Version 3.16.0 of the Anthropic Java SDK was released on 2026-12-01 with two features and one performance improvement. It added support for Claude Managed Agents on Amazon Bedrock, and it added the `storage_not_ready` error code. On the performance side, the client began deriving the JSON schema of an output class or a tool class only once.